A `not_found_error` reading `Remote session not found.` comes from the Claude Compliance API with status 404, and a `pending` session status is only one of its causes. The others are a `cse_...` session ID that does not exist, a session that has been deleted, and a session owned by an organization that the calling key cannot read. To check for deletion, call `GET /v1/compliance/apps/sessions/remote`, which lists sessions in the cloud. A session that no longer appears there was deleted, and its transcript is not retrievable.